An eval's headroom equals its ceiling minus its baseline score, so it measures how much improvement is still possible. When evaluating a Claude API application, place headroom beside two other numbers: the noise floor (the half-width of the paired-difference 95% confidence interval on the target metric) and the smallest improvement the team would actually ship on. If the noise floor exceeds either the headroom or that smallest improvement, the eval is too noisy for the decision.